**We manage a lot of employee laptops. My understanding is that Claude's prompt-checking hook doesn't need an agent pushed to each machine. Correct?**

Correct. The inference hook for Claude Enterprise runs on Anthropic's servers, so there is nothing to install on anyone's device. For the same reason, it applies across supported Claude products. The part that sits on your side is the AI security server, which your organization or your security vendor runs. The hook sends each governed prompt to that server and waits for an allow or deny verdict before inference starts. Keep the qualifier in mind: Anthropic describes the coverage as extending to supported Claude products.